# The claude-tag-troubleshoot plugin: an overview

Anthropic's GitHub repository anthropics/claude-tag-plugins holds a set of plugins for @Claude. One of them, claude-tag-troubleshoot, is aimed at the agent itself: it is a Claude Code plugin that helps users set up @Claude and debug it.

The plugin's README defines @Claude as the agent that responds when someone tags `@Claude` in a connected chat surface. Remote Claude Code sessions back the agent, so a tag in chat is answered by an agent that depends on a Claude Code session running remotely.

The work of claude-tag-troubleshoot falls into two parts, which match its two purposes of setup and debugging.

**Explaining configuration.** The plugin lays out the configuration model of @Claude. That model covers agents, agent scopes, identity profiles, connections, GitHub repos and custom instructions. The plugin also explains how settings are inherited, and the order it gives is organization → workspace → channel. The organization is the top of that chain, the workspace sits in the middle, and the channel is the last level.

**Diagnosing loading failures.** A plugin or skill that was configured in admin settings may fail to load. In that case claude-tag-troubleshoot works out why and tells the user how to fix it. The diagnosis is carried out from inside a running session.

The license for claude-tag-troubleshoot is Apache 2.0.